**Postmortem: the model swap that looked free**

*Background.* A developer was hill-climbing a Claude-powered app with `/claude-api hillclimb`: run a fixed eval, make one change, rerun, compare. In one round the app switched to a different model, yet every row of that round's results was priced like the baseline.

*Cause.* The eval runner filled the `model` key of each `results.jsonl` row from its own configuration value, which the change had not updated. In this workflow `cost_usd` is not a figure the runner produces. It is worked out afterwards, row by row: the row's `usage` is priced at the rates of the row's `model`, and `judge_usage` is added at the rates of `judge_model` if the row has those keys. A wrong `model` string therefore meant wrong rates.

*Fix.* The runner now copies `model` from the API response. The recorded name follows whichever model actually answered, so a swap cannot drag an old rate along.

*Follow-ups.*

1. The new model was a custom one, so its input and output rates went into `_state.json`, the loop's state and report config file:

```json
"prices": { "my-custom-model": {"in": 2.0, "out": 8.0} }
```

2. The same file's `perf_fields` list labels the performance figures:

```json
"perf_fields": [
  {"id": "cost_usd",  "label": "Cost",    "unit": "$"},
  {"id": "latency_s", "label": "Latency", "unit": "s"}
]
```

3. The full report viewer derives cost whenever it is on disk. When it is absent, cost is calculated for each row at reporting time, with cache writes at 1.25× input; the cache-read price depends on the model. The status table's `$/run` and `spend` come from those per-row values.